**Paying more for faster Claude Opus 5.5 turns on Foundry**

Faster Claude Opus 5.5 responses from a self-hosted Claude Managed Agents server backed by Microsoft Foundry cost more than standard and take changes in three places. Foundry needs a deployment whose name matches the fast model's ID. The server's settings file needs this YAML entry, with the change applied:

```yaml
models:
  settings:
    claude-opus-5-5-fast: {}
```

Each agent then names that model and carries no `speed` field (`Speed` in the C# and Go SDKs). The ID used in all three places is `claude-opus-5-5-fast`.